Five tools are listed for the Claude marketplace plugin whose tagline is "Find your next hike." Three of them are named for ways of locating trails: `find_trails_near_location`, `find_trails_within_bounds` and `search_trails_by_name`. The remaining two are named for retrieving information about a trail: `get_trail_weather_overview` and `get_trail_details`. Together they make up the tool list of the AllTrails plugin for Claude.